**If someone disputes a line that Claude Cowork wrote in our decision log, how do we check it without rereading the whole conversation?**

Have Claude link each item to where it came from. The suggested decision-log prompt for Claude Cowork asks for "links back to the source messages" as part of every entry. For a chat thread, the reference is the thread permalink; for email, it is the email chain saved in your working folder. With those in place, every line in the entry is one click from the conversation that produced it, so a colleague who doubts an owner or a date can open the original exchange and read what was said.